**Two ways a revocation can miss**

A removed network rule can reappear, or an entry can fail to match, in the openshell-policy reference of anthropics/claude-quickstarts. The first case arises when a destination is reached by two rules and only one goes: nothing gets listed as revoked, so promote (which adds grants that sessions used to `policy.yaml`) offers that rule once more. The second comes from text matching, under which a wildcard host is not a match for the individual hosts under it. Both limits concern `revoked.txt`, the file to which shrink, the step that drops unused access, adds one line per removed destination in the same diff.